**`stop_details.fallback_credit_token` in beta Messages API refusals**

`fallback_credit_token` is an opaque code in the `stop_details` of a refusal from Claude's beta Messages API (`POST /v1/messages`). It refunds the cache-miss cost when the refused request is retried on the fallback model. To use it, pass the value as `fallback_credit_token` on the retry request. The token expires 5 minutes after the refusal. Its value is `null` when the refused model isn't eligible for a fallback credit.